**Q: I thought MCP elicitation couldn't handle arrays at all. How can a server let the user tick several options, then?**

Elicitation, where a server asks the user for input through the client, does not support arbitrary JSON types such as arrays and objects, so that clients can display choices easily. SEP-1330 added one structured case: multi-select enum schemas. The proposal reasoned that choosing several values from a fixed list is easy to implement, and in the UI it amounts to checkboxes instead of radio buttons. SEP-1330 is a Standards Track proposal created 2025-08-11 with Final status. It is preserved as a historical record of the accepted design, so later protocol changes are not reflected in it and the current MCP specification is authoritative.